# How to move an integration from Claude Fable 5.1 to Claude Fable 5.2

The migration starts with one edit. Wherever your code names the model, replace `claude-fable-5-1` with `claude-fable-5-2`. In Python, the old and new assignments look like this:

```python
model = "claude-fable-5-1"  # Before
model = "claude-fable-5-2"  # After
```

The new ID selects the model, but code that ran on Claude Fable 5.1 can still break. Five areas need review afterward:

1. History editing: whether your code changes earlier parts of a conversation.
2. Model switches: whether a router or fallback hands conversations from one model to another.
3. The computer use tool: which version your requests declare.
4. The advisor model: which model the advisor tool is configured to use.
5. Evals: running them again against the new model.

History editing applies when your own code assembles the `messages` array. The API's prefix check tests whether anything ahead of a thinking block has changed since the model produced that block, including the `system` prompt, the `tools`, and earlier messages. Claude Fable 5.2 answers a failed check with a 400 error. The Claude Fable 5.2 migration guide has a prefix check test, and running it tells you whether your code edits history.

For the evals, add an effort sweep, which means running the same tests at several effort levels. The effort parameter controls how deeply the model thinks. Claude Fable 5.2 defaults to `high`, so begin the sweep at `high` and compare other levels against that result.